**Some recipes I extract have no cooking time, so I set `required = false` on that property. The schema from the Claude Java SDK still lists it as required. Bug?**

That's expected behavior. When the Claude Java SDK derives a structured outputs JSON schema from a Java class, it always marks all properties as required. It ignores the `false` value in Jackson's `@JsonProperty(required = false)`.

```java
static class Recipe {
    public String title;

    @JsonProperty(required = false)
    public String cookingTime;
}
```

Both `title` and `cookingTime` are required in the schema derived from this class. One workable approach is to keep the property and describe what to write when there's no value, for example `@JsonPropertyDescription("The cooking time, or 'none' if the dish is not cooked.")`. If the property doesn't belong in the schema at all, `@JsonIgnore` excludes it.